**Q: My Code session hit the token limit last night and this morning it had carried on without me. Bug?**

No, that's auto-continue, a feature that Claude Desktop v20.10192.0 (2026-12-29) added for third-party (3P) deployments. A Code session that the token limit had stopped went on by itself when the limit reset, as long as the reset came within 24 hours.

Administrators could make it opt-in. Setting `autoContinueAtUsageLimit` to `false` kept auto-continue off unless a user turned it on, so the value didn't forbid the feature outright. That setting went in Claude Code's managed settings.